**What's in the `sub` claim of an STS token, and what audience should my Claude rule expect?**

*Writing a Workload Identity Federation rule so a Lambda can call the Claude API. I guessed the subject would be the function name.*

The subject is the IAM role, not the function. In a token from AWS STS `GetWebIdentityToken`, `sub` holds the calling role's ARN in the form `arn:aws:iam::<account>:role/<role-name>`. A Claude federation rule matches on that ARN and on the audience you pass to `GetWebIdentityToken`, which is `https://api.anthropic.com`. The `match` block for a role named `inference-worker` reads:

```json
"match": {
  "subject_prefix": "arn:aws:iam::123456789012:role/inference-worker",
  "audience": "https://api.anthropic.com"
}
```

Replace the account ID and role name with those of the role your Lambda function runs as.